A tidy-minded contributor notices a walkthrough file with an odd name and is about to rename it to the conventional one. In the claude-quickstarts NVIDIA OpenShell demo, the file Claude Code follows for setup is deliberately called `setup-skill.md`. The reason is `ant apply .`, the command that creates the demo's agent and self-hosted environment: it treats a directory containing `skill.md` as a skill resource, so that name is avoided.

If the contributor wants the walkthrough available as a skill in any Claude Code session, the way to do it is a copy:

```sh
cp setup-skill.md ~/.claude/skills/openshell-sandbox/SKILL.md
```

The target directory must exist first. Even when loaded this way, the walkthrough still runs from the demo's directory. The file also serves as the index to OpenShell's policy reference.